Kenji wants most of Claude's helper workers to use one model, but his code-review helper names its own model in its definition file and should keep it. Earlier, his environment variable had overridden that choice.

Claude Code 2.1.251 (August 28, 2026) changed `CLAUDE_CODE_SUBAGENT_MODEL` so that it set the default model for subagents, the workers inside a session, rather than overriding everything. From that release, two things took precedence over the variable: the `model:` field in an agent definition, and an explicit model given when a subagent is spawned. Kenji keeps the variable set and leaves `model:` in the reviewer's definition.

Someone who wants one model everywhere has a later option. Version 2.1.257 (September 1, 2026) added `CLAUDE_CODE_SUBAGENT_MODEL_FORCE`, which applies `CLAUDE_CODE_SUBAGENT_MODEL` (or the main model) to every subagent, ignoring per-spawn and agent-definition overrides.